A code reviewer at a garden-supply retailer is reading a pull request that lets Claude check nursery wholesalers' stock pages. The author has drafted a tool entry with `"name": "browser"` and left a comment asking which beta header to send.

Both details should go. The Claude API's browser use tool, through which Claude drives a browser the retailer's application runs, is declared as a single entry in `tools`:

```json
{"type": "browser_toolset_20260801"}
```

The entry has no `name` field, and the request needs no beta header. One entry covers the toolset's member tools, the individual actions such as `navigate`, `read_page` and `screenshot`, so they are not listed as separate tools. The reviewer should also confirm the model: the tool runs on Claude Opus 4.8 and later, Sonnet 5 and later, Haiku 5.5, and Fable and Mythos models, and not in Managed Agents.